Two questions about auto memory in Claude Code each have their own key. Where should auto memory be stored? Pick a directory and give it to `autoMemoryDirectory`. Should auto memory be active or not? That switch is `autoMemoryEnabled`. You can write either key in user, project, local or organization-managed settings.